**Q: ZDR is listed as step three of the user profiles setup for the Claude API. Is it blocked until steps one and two are finished?**

No, you can start it earlier. Step one is creating a user profile for each end customer (a customer who uses Claude through your product or platform) and sending its ID on every request for them. Step two is checking that those requests carry an ID. The zero data retention (ZDR) step can begin before either is complete. It applies if you offer end customers ZDR in promptable offerings on certain models. Within that step, the order still holds: accept the terms covering their traffic, then check which end customers are eligible and split your traffic into workspaces.